**Four prompting needs that point to examples**

You may need Claude's output to match a specific JSON structure or another complex format. You may want an exact tone or style. Your inputs might be ambiguous and require a demonstration of how to treat them, or the task might have corner cases and edge scenarios that the prompt has to capture. All four needs are particularly well served by the same technique: adding sample input/output pairs to the prompt, known as one-shot prompting (one example) or multi-shot prompting (several).